The `available` array from `claude plugin list --json --available` mixes marketplace plugins that aren't installed with ones installed only for other projects. On Claude Code v2.1.349 or later, the second kind is flagged with `onlyInOtherProjects` set to `true`. Those entries always carry one more boolean, also from v2.1.349: `false` if some setting that applies in this project turns the plugin on or off, `true` if none does. That companion field is `notInSettings`.

```bash
claude plugin list --json --available
```